**No Claude Code notification in an unsupported terminal**

In a terminal other than iTerm2, Ghostty, Kitty, or Terminal.app, Claude Code's default `"auto"` mode gives no alert when a task completes or a permission prompt waits. The first three get desktop notifications once detected, and Terminal.app gets the bell only if its audible bell has been switched off. To have the bell character rung regardless of terminal, the user selects `"terminal_bell"` for the setting `preferredNotifChannel`:

```json
{ "preferredNotifChannel": "terminal_bell" }
```